**The trailing reminder text block**

The reminder text block is a fallback for per-turn reminders on the Claude API when `mid-conversation-system-clear-at-2026-08-21`, the beta for turn-scoped system messages, is not in use. It is an ordinary text block in the user message, positioned after that message's `tool_result` blocks.

```json
{"type": "text", "text": "Reminder: cite the file you changed."}
```

Copies sent on earlier turns stay in the transcript. Removing them would alter the cached prefix and invalidate the messages cache from that point.